**Worked example: reading a Get Plugin Version response**

An administrator at a Claude Enterprise organization looks up one version of a Plugin through the Claude Plugins API. (The API is unavailable to Claude Platform (Claude Console) organizations and to those with HIPAA readiness enabled.) The request is:

```bash
curl https://api.anthropic.com/v1/organizations/plugins/$PLUGIN_ID/versions/$VERSION \
    -H 'anthropic-version: 2026-10-21' \
    -H "Authorization: Bearer $ANTHROPIC_API_KEY"
```

A 200 response holds a `BetaPluginVersion` object like this one:

```json
{
  "id": "pluginver_01KaZmQpRsTuVwXyZ2b4c6d8",
  "components": [
    {"description": "description", "name": "review-pr", "type": "skill"}
  ],
  "content_scan": {
    "assessment": "warn",
    "reason": "credential_exposure",
    "status": "completed"
  },
  "created_at": "2026-03-14T09:26:53.589793Z",
  "created_by": {
    "email_address": "user@example.com",
    "type": "user_actor",
    "user_id": "user_01WxYzAbCdEfGhJkMnPqRsTu"
  },
  "description": "Reviews pull requests against your team's conventions.",
  "display_name": "Code Review Helper",
  "manifest_version": "1.2.0",
  "plugin_id": "plugin_01JyHfbRkZvD1gW7oTqXc3Ne",
  "reach": "contained",
  "release_notes": "Adds a review checklist for database migrations.",
  "type": "plugin_version"
}
```

Identity comes first. `type` is `"plugin_version"`, `id` names this version and `plugin_id` names the Plugin it belongs to. The descriptive fields follow: `display_name` is "Code Review Helper", `manifest_version` is "1.2.0", `description` and `release_notes` hold prose about the Plugin and this version, and `reach` reads "contained".

The `components` field is an array. Each entry has a `name`, a `description` and a `type`, and the single entry here is "review-pr", of type "skill".

For origin, `created_at` gives a timestamp, while `created_by` is an object of type "user_actor" with a `user_id` and an `email_address`.

Finally, `content_scan` has three fields. In this response `status` is "completed", `assessment` is "warn" and `reason` is "credential_exposure", so a completed status can appear together with a warning.